**Q: Surely the newest Claude models all track their leftover context by now? I read that it's called context awareness.**

The name is right, but it isn't a feature of every recent model. Only Claude Sonnet 4.5 and Claude Haiku 4.5 have context awareness. Those two track their remaining context window throughout a conversation, which lets them manage a long-running task against the space that is left rather than guess how many tokens remain.

It works through tags that the Claude API injects, and no other model receives them. Claude Sonnet 4.5 is also retired on Anthropic-operated platforms. For another model, the way to provide an explicit budget is task budgets, a beta feature limited to models that support it.